Analysis runs by the merchant agent in Anthropic's `commerce-agents` repository are bounded both in time and in count. The number of runs that the executor permits per turn is `max_delegate_calls_per_turn`, and the point at which an individual run is stopped is `analysis_timeout_s`. These runs belong to the `run_analysis` delegate, which `analysis.py` in the `merchant_agent_runtime` package builds on the condition that `enable_analysis` is set.